`teardown.py` is the cleanup script of the Sentry triage quickstart for Claude Managed Agents in anthropics/claude-quickstarts. It archives everything, clears the deployment ID from `.env` and removes `claude-lock.json`. Another file in the same directory, `skill.md`, holds the mental model, gotchas, setup checklist and debugging notes. The quickstart requires the `anthropic` package at version 2.0.0 or later.